`search-discovery` is the skill that tells the shopping agent in Anthropic's `anthropics/commerce-agents` repository how to handle an item the store cannot supply right now. The agent shows that item as unavailable. Whatever it offers in the item's place, it introduces as a stand-in, so the replacement is labelled as a replacement when the customer first sees it.